**Maintenance notes: duplicated and hand-copied logic in the Claude SDKs**

The CLAUDE.md file of anthropics/anthropic-sdk-rust, the repository of the Anthropic SDK for Rust, warns that much hand-written logic exists more than once and that a fix to one copy goes to the others in the same pull request. Two places show the problem, and a third rule concerns block types that the code has not yet met.

The first place is the set of cloud platform clients. Each of them resolves credentials and translates requests, so they are copies. The translation puts `model` into the URL and places `anthropic_version` and `anthropic_beta` in the body. The rules that the Claude SDKs share call this mapping and do not count it as rewriting the request.

The second place is the stream accumulators, which assemble a message from streamed events. They copy the fields of the `message_delta` event by hand, so a field that is missed is dropped quietly. The list of copied fields therefore needs a tripwire test. When codegen adds a field, the contributor handles it for both stable and beta and updates the tripwire afterwards.

Content blocks raise a related issue, because some of them have no deltas at all. The `content_block_start` event delivers `redacted_thinking` blocks, server-tool results and MCP tool results complete. Compaction follows another pattern, a placeholder followed by a single delta. Since new block types continue to appear, the shared default is to pass a whole block through.